SEP-2577, created 2026-04-14, required no reference implementation. The proposal only marked existing Model Context Protocol (MCP) functionality, namely Roots, Sampling and Logging, as deprecated, and it introduced no new protocol behavior. Its schema change consisted of JSDoc `@deprecated` tags in the TypeScript schema, as in this example for the `roots` client capability:

```typescript
/**
 * Present if the client supports listing roots.
 *
 * @deprecated Deprecated as of this specification version. Will be included
 * in all versions released within one year, then may be removed.
 */
roots?: {
  listChanged?: boolean;
};
```